**Why can't I dictate to Claude in the browser version of PowerPoint?**

*A colleague dictates to Claude in PowerPoint, but I open my decks in the browser and can't do it. Did I miss a setting?*

You haven't missed anything. Dictation in Claude for M365 requires the desktop version of Excel, PowerPoint, Word, or Outlook. In Office on the web it isn't available, and the reason is technical: add-ins hosted in a browser cannot access the microphone. To dictate to Claude, open the desktop PowerPoint application and use Claude for PowerPoint there. Dictation also requires that your organization use direct Claude authentication rather than a third-party platform, so the desktop app alone is enough only when that second condition is met.